**Telling whether a git worktree was kept or removed (TypeScript Agent SDK)**

After an agent leaves a git worktree, a separate working directory of a repository, an app on the Claude TypeScript Agent SDK can check `action` for `"keep"` or `"remove"`. The same result always includes `worktreePath`, `originalCwd` and `message`. The numeric `discardedFiles` and `discardedCommits` may be absent, as may the `worktreeBranch` and `tmuxSessionName` strings. All of this is `ExitWorktreeOutput`, returned by the `ExitWorktree` tool.

```typescript
function report(output: { action: "keep" | "remove"; worktreePath: string; discardedCommits?: number }) {
  if (output.action === "remove") {
    console.log(output.worktreePath, output.discardedCommits);
  }
}
```